# Code review: moving a Claude Code self-hosted runner to the Agent Proxy

**Change under review.** A team runs Claude Code cloud sessions in a self-hosted environment, a public beta on Team and Enterprise plans that is off by default. The change points their runner, the process that executes sessions, at a self-hosted Agent Proxy. That proxy adds saved credentials to sessions' requests, is in public beta, and needs Claude Tag. The settings are summarized here with values omitted:

```text
Environment:        HTTPS_PROXY (corporate egress proxy)
Runner flags:       --proxy-authorization-file (existing)
                    --agent-proxy-url (added)
Runner egress rule: not applied
```

**Comment 1, blocking: conflicting flags.** The runner can add a `Proxy-Authorization` header to each connection it opens to a corporate proxy that requires one. However, `--agent-proxy-url` can't be combined with `--proxy-authorization-file`. Switching to `--proxy-authorization-command` won't help, since the same restriction covers it. One side has to go.

**Comment 2: wrong assumption about `HTTPS_PROXY`.** The change description says that traffic to the Agent Proxy will pass through the corporate egress proxy. It won't. The two proxies are separate, and both the runner and its sessions connect straight to the Agent Proxy, ignoring `HTTPS_PROXY` for it.

**Comment 3, blocking: missing egress rule.** With this flag in place, the runner registers and polls through the Agent Proxy by default, and Claude Code sends each session's requests there, including those to `api.anthropic.com`. A session can still reach other hosts directly, because only the runner egress rule prevents that. Apply the rule to every runner in the fleet.